**Q: If I switch on `enable_analysis` in the commerce-agents merchant agent, the analysis helper still has no way to stage changes, correct?**

Correct: the analysis delegate holds no staging tool. In anthropics/commerce-agents, `enable_analysis` is off by default. Turning it on registers `run_analysis`, a `DelegateExtension` built by `build_analysis_delegate` in `merchant_agent_runtime/analysis.py`. The delegate's tools are a submit tool, a progress tool and the `ANALYSIS_READ_TOOLS` from `merchant_agent/analysis.py`. It also gets a query tool when the backend implements `MerchantBackend.execute_analysis_query`, and in that case `analysis_sql_only` leaves the per-series reads off. The delegate's result is recorded in `seen_analyses` and rendered as its own metrics card.